**Labeling a payout that is in the ledger but not yet matched**

Sometimes a payment processor's payout is already a line in the ledger and is still waiting to be matched to a document. Anthropic's small-business plugin treats this as the bank-feed case, and its Close Packet Format Reference notes that it is the shape usually seen with Xero. On the Reconciliation sheet of the month-end-prep skill's close packet, such a payout gets the status `UNRECONCILED_IN_LEDGER`.